**Cost modeling: does any Claude model change price once a prompt passes a certain length?**

One does. On Claude Haiku 5.5, prompts over 100,000 tokens cost more. On the other Claude models, long-context requests through the Claude API are billed at standard pricing, so prompt length doesn't move you to a different rate. For your cost model, treat Claude Haiku 5.5 as having a threshold at 100,000 tokens and check which of your prompts cross it. An 80,000-token prompt is below that line, while a 120,000-token prompt is above it. The token counting API can estimate a request's size before you send it.